A scheduler regression, as described in the correlation table of the fictional runner-infra example in Anthropic's oncall-kit, is a state where CI capacity exists but isn't being assigned. The table says it is the usual explanation when queue age is climbing, the available-runner count is normal, and a scheduler deploy happened in the window. The step it suggests is to propose rolling back that scheduler deploy. The row cites one fictional incident, INC-113.